**Q: Submitting an MCP server to the Anthropic Directory. Required annotations? Any limit on tool names?**

Yes to both. The tool-design reference in the `build-mcp-server` skill (from the `mcp-server-dev` plugin in anthropics/claude-plugins-official) lists these among the pass/fail review criteria for servers submitted to the Anthropic Directory:

- Every tool must include the `readOnlyHint`, `destructiveHint` and `title` annotations. These determine auto-permissions in Claude.
- Tool names must be at most 64 characters.

As UX hints, `readOnlyHint: true` marks a tool with no side effects and `destructiveHint: true` marks one that deletes or overwrites. The reference also lists other criteria, and it points to https://claude.com/docs/connectors/building/review-criteria for the full list.